**Q: What exactly is the Anthropic app that touches our Key Vault key, and how much can it do in our tenant?**

With customer-managed encryption keys (CMEK) for Claude on Azure Key Vault, Anthropic reaches your key through one multitenant application:

- **Name:** `anthropic-cmek-client-us`
- **Client ID:** `8635ae1a-3e5d-44e8-a4ed-e0f614466f87`

Its reach is narrow. The application requests no Microsoft Graph permissions. The role that you assign to it allows two things: reading your key's metadata, and using your key to wrap and unwrap other keys.

Use only the name and client ID shown here. If a different name or ID arrives by email or chat, never use it.